**Q: Where do batch results end up? I was going to line up result 1 with request 1, result 2 with request 2, and so on.**

Matching by position can pair the wrong answers with your requests. In the Message Batches API, the batch object's `results_url` field points to a `.jsonl` file containing the results of the batch's requests. It is specified only once processing ends and is null before that. Results in the file are not guaranteed to be in the same order as the requests you sent. Use `custom_id` instead: it is the ID you assign to each request when creating the batch, such as `my-custom-id-1`, and it must be unique within that batch. Look each result up by its `custom_id`.